The migration checklist for a product-review analyzer has one line: "fix the chat call." Yet the app also sizes up long review sets before sending them and processes the backlog in bulk overnight, and those two paths build their requests separately.

The Messages API breaking changes in Claude API version `2026-10-21` reach all three. They apply to `POST /v1/messages`, to token counting, and to each request inside a Message Batch created with `2026-10-21`.

So the checklist needs the same audit for every path:

* no `document` block directly in an `assistant` message
* no non-empty `citations` array on a `text` block in a `user` message
* no `temperature`, `top_p`, or `top_k`

Each of these returns a 400 error in the new version. Testing the counting and batch paths against `2026-10-21` before release will expose anything missed.